Some tasks for Claude never leave web pages. Computer use in the Messages API operates a full desktop through screenshots, clicks and typing, which is more than such a task requires. A tool that works on the page directly, reading it and acting on it without any full desktop, matches the job more closely. For web-only work, that tool is browser use.